**Deciding what happens when the checker itself breaks**

Samir runs infrastructure for a small company. A validation script inspects shell commands before Claude Code executes them, and he wants to state plainly that a command must not go ahead if the script itself fails.

The script is a command hook, a shell command that Claude Code runs automatically on an event. Its optional `onFailure` field decides whether the action that triggered the hook goes ahead when the hook fails. The field takes `"continue"` or `"block"`, and it requires Claude Code v2.1.295 or later.

```json
{
  "hooks": {
    "PreToolUse": [
      {
        "matcher": "Bash",
        "hooks": [
          {
            "type": "command",
            "command": "/path/to/validate.sh",
            "onFailure": "block"
          }
        ]
      }
    ]
  }
}
```

For a hook whose failure shouldn't stop work, such as a logger, Samir would write `"continue"`.